**Q: Some of our questions have no single document that answers them, like how big a market is or whether a founding team is any good. How does Claude go about those?**

Anthropic's guide "The AI investment firm" calls these open questions and uses both examples: sizing a market and assessing a founding team. It describes an agent working in three steps. First, the agent breaks the question into subquestions. Next, it searches independent sources for evidence. Finally, it returns either a cited report or a diligence checklist with findings. The guide groups this work under the front-office use case of conducting deep research, diligence and red-teaming.